**Zoom Windows Meeting SDK v6.7.2.26830**

Version v6.7.2.26830 of the Zoom Windows Meeting SDK is the stated basis for a guide that covers raw video in YUV420 (I420) format, PCM audio, alpha channel mode and troubleshooting of missing, corrupted or dropped frames. That guide is the "Raw Video Capture Example" in the partner-built Zoom plugin for Claude, which Anthropic's knowledge-work-plugins repository hosts.